Femi Anderson's team reaches Claude through Claude Platform on AWS, and he needs to look up one model's details from a shell. The curl command he borrowed from a colleague uses an API key and the `api.anthropic.com` host, which does not match his setup.

On Claude Platform on AWS, the beta Get a Model endpoint lives on a regional host, and the request is signed with AWS SigV4 using his AWS credentials:

```bash
curl https://aws-external-anthropic.$AWS_REGION.api.aws/v1/models/$MODEL_ID \
    -H 'anthropic-version: 2026-10-21' \
    --aws-sigv4 "aws:amz:$AWS_REGION:aws-external-anthropic" \
    --user "$AWS_ACCESS_KEY_ID:$AWS_SECRET_ACCESS_KEY" \
    -H "x-amz-security-token: $AWS_SESSION_TOKEN" \
    -H "anthropic-workspace-id: $ANTHROPIC_AWS_WORKSPACE_ID"
```

The region appears both in the host and in the signing string. The session token goes in `x-amz-security-token`, the workspace in `anthropic-workspace-id`, and `MODEL_ID` holds the model identifier or alias Femi wants to inspect.